**`pdf` and `parts` outputs of the `Read` tool (TypeScript Agent SDK)**

`pdf` and `parts` are the two outputs a PDF read can return, and in both cases Claude receives the file's contents inside the Read call's `tool_result` content. The `pdf` output carries a summary `text` block and then a `document` block. The `parts` output carries the summary `text` block and then one block per extracted page. Each page block is an `image` block, or a `text` block naming the page when Claude Code couldn't render it as an image. Before Agent SDK v0.3.242, Claude Code delivered the contents as a separate `user` message after the tool result.